**k12-teacher-skills: where do I report abusive behavior?**

Write to support@anthropic.com. That is the contact given by the Code of Conduct of anthropics/k12-teacher-skills, Anthropic's GitHub repository with the source code and evaluation framework for the agent skills included with Claude for Teachers. You do not have to be the target to make a report: the instruction is addressed to anyone who experiences or witnesses unacceptable behavior. If you see someone else being harassed or insulted in an issue or pull request, the same address, support@anthropic.com, is the one to contact.